The scope of Enterprise Frontier Safeguards (EFS), the beta Zero Data Retention offering, is Messages API requests in a workspace configured for it, whichever model they call. Outside that scope is data that Claude Platform features store for their own use. The exclusion holds even when the feature is used within a Messages API request. Code execution containers, Files API uploads, Batch API results, and Claude Managed Agents sessions are examples of such data.